**SWOT as four bulleted lists under one parent tag. How do I show Claude that in an example format?**

Nest the four tags inside `<swot>` and put a formatting hint in each. SWOT stands for strengths, weaknesses, opportunities and threats, and Anthropic's competitor template lays them out like this:

```text
<swot>
  <strengths>- Bullet points</strengths>
  <weaknesses>- Bullet points</weaknesses>
  <opportunities>- Bullet points</opportunities>
  <threats>- Bullet points</threats>
</swot>
```

The text "- Bullet points" signals how the field should be formatted. This block is itself nested in an outer `<competitor>` tag, between `<overview>` and `<strategy>`. In the sample reply for that prompt, Claude analyzes AcmeGiant and AcmeDataCo and fills all four tags with bulleted lists for each company, three items per list.